**Q: Who can change how long our company's data is kept on Claude Enterprise?**

On the Claude Enterprise plan, two roles can do it: Primary Owners and Owners. Someone holding either role can set a data retention period, and that period applies across the whole organization. If you want the period changed and hold neither role, take the request to a Primary Owner or Owner.

This control belongs to the Enterprise plan. Claude API customers have different options: Anthropic's standard 30-day retention or, on eligible endpoints and models, Zero Data Retention.